**Which key for which job? Choosing credentials for Claude usage and cost reports**

An enterprise with a parent organization and several child organizations works with three kinds of key when it reports by project or tag in Claude's usage and cost analytics API. These reports are in beta, under the header `analytics-usage-cost-2026-08-24`. A parent organization's key reports across the child organizations. A child's Analytics API key belongs to one organization. An Enterprise Admin API key is the one that lists tag keys.

| Job | Key to use |
| --- | --- |
| One row per project across child organizations | Parent organization's key, under the conditions below |
| Group or filter by project tag, or by chat and session tag (`claude_apps`) | Each child's Analytics API key |
| Look up project names | Each child's Analytics API key |
| See which tags members can add to chats and sessions | Enterprise Admin API key with `read:project_tags` |

Tags are defined separately in each organization, so a tag grouping or tag filter sent with the parent's key returns `400`. Names need child keys because the parent's key can't call Get Chat Project Usage or Get Project Usage.

The first job has two conditions. Every organization that the request reads must have access to project tags, whether the request groups by `claude_project_id` or filters with `claude_project_ids[]`. Otherwise the response is `400`, and the remedy is to name only the organizations that have access in `organization_ids[]`. Grouping by `claude_project_id` with the parent's key is also restricted to a range of at most 31 days, a `time_bucket_width` of `1d` or none, and no other dimension such as `model`. The dimensions `cost_type` and `token_type` don't count as other dimensions.

For the last job, call List Project Tag Keys. Members can add a tag to chats and sessions when its `allow_on_chats_and_sessions` is `true`.